**Support ticket about a Messages call from six weeks ago. Can the Console tell me whose user profile it carried?**

Not for a request that old. The Logs page in the Claude Console (platform.claude.com/messages/logs) lists Messages API requests from the last 30 days only.

For a Claude API request inside that window, open it on the page. If it carried a user profile ID, the ID appears as **User profile**, which makes this a handy spot check of end-customer attribution.

The page also leaves out some kinds of traffic regardless of age: batch, Claude Code, Claude Agent SDK and Claude Managed Agents requests aren't listed. For older or unlisted requests, your own logs can show the ID you sent, if you recorded it.